# How to deploy Claude for Microsoft 365 from the Add-ins page (Claude for Government)

Claude for Microsoft 365 is an Office add-in that puts Claude in a pane beside an open Excel workbook, Word document, or PowerPoint presentation. In Claude for Government it is in early access, and an agency requests access through its Anthropic representative. An administrator installs it by uploading the manifest, a small XML file that tells Office where to load the add-in from. The agency's Claude for Government host serves that file at `/office/manifest-fedstart.xml`.

GCC, GCC High, and DoD tenants use **Settings > Add-ins** in the Microsoft 365 admin center, which is Microsoft's Centralized Deployment. The reason is that Microsoft doesn't offer the **Integrated apps** page in its government clouds.

With the manifest saved on your device:

1. Sign in to the Microsoft 365 admin center for your cloud, using an account that can deploy add-ins.
2. Select **Show all** in the left pane, then **Settings > Add-ins**.
3. Select **Deploy Add-in**, then **Next**.
4. Find **Deploy a custom add-in** and select **Upload custom apps** beneath it.
5. Pick the option to upload a manifest file from your device, browse to `manifest-fedstart.xml`, and select **Upload**.
6. Choose who gets the add-in on the **Configure add-in** page.
7. Select **Deploy**.

In step 5, supply the file itself rather than its web address. That way Microsoft's service doesn't have to reach your Claude for Government host.

Allow up to 24 hours for the deployment to arrive for every assigned user. Some users may also have to restart the Office application before they see the add-in.